To keep his code tidy, a junior engineer named Arjun shortened a server's operation label to `weather` when sending requests, and he renamed its place input to `city`. His lead flagged both changes before they shipped.

In a Model Context Protocol (MCP) `tools/call` request, `name` must match exactly the tool name from the `tools/list` discovery response, so that the server can identify which tool to execute. The discovered name is `weather_current`, and a simplified version is not a substitute. The `arguments` object contains the input parameters as defined by the tool's `inputSchema`, the JSON Schema published with the tool. For this tool, `location` is required, while `units` is optional and defaults to `"metric"`.

```json
"name": "weather_current",
"arguments": {
  "location": "San Francisco",
  "units": "imperial"
}
```

These two members sit inside the request's `params`, next to the standard `_meta` fields.